`adspirer-search-creative` is the ad-copy skill of Adspirer Search Ads, a Claude plugin made by Adspirer. It writes new search-ad copy for Google and Microsoft and refreshes existing copy. In doing so it draws on brand evidence, keeps to supported formats, and makes its updates under approval control.